A partner inherits a case from a colleague on leave and opens the timeline file. Where does it say whether the underlying documents were screened? If it was built with the `/chronology` skill from Anthropic's claude-for-legal repository, the answer is in the chronology header. Before extracting, the skill makes the user choose a privilege posture, and it tells Claude to record that choice in this form:

```
privilege_posture: A-cleared | B-mixed | C-aborted
```

`A-cleared` means the user had already screened all sources. `B-mixed` means they were mixed or not yet screened. `C-aborted` means the skill was paused so that screening could happen first. For B or C, Claude is also told to record the rationale briefly, so the partner should find a short reason with either value.